**Q: Our Zoom webhook subscription is configured. Once the app is running, what does the backend actually do to follow a particular meeting?**

The Zoom plugin for Claude lays out three runtime steps for its REST API + webhooks pattern in the guide "Retrieve Meeting Details and Subscribe to Events". First, call `GET /meetings/{meetingId}` to get details such as the topic, `join_url` and host. Second, store the meeting ID so the backend remembers which meetings to track. The guide's example uses a set and advises Redis or a database in production:

```javascript
const trackedMeetings = new Set();
// after fetching the meeting
trackedMeetings.add(String(meeting.id));
```

Third, the webhook handler, `POST /webhooks/zoom` in the guide's flow, receives Zoom's events for all meetings, filters them by meeting ID, and processes started, ended and participant events.